**Q: Why does the Claude apps gateway want a database, and how big does it have to be? We have an old Postgres 12 instance available.**

The Claude apps gateway, the self-hosted service between Claude Code and your model provider, uses PostgreSQL to back the device sign-in flow and its rate-limit counters. It needs PostgreSQL 11 or later. A managed PostgreSQL service works, including the smallest tier.

Your Postgres 12 instance qualifies under one condition: PostgreSQL 11, 12 and 13 require Claude Code v2.1.290 or later on the gateway server, which is higher than the gateway's general minimum of v2.1.195.

TLS on the database connection is recommended. Add `?sslmode=verify-full` to the URL that you set as `store.postgres_url` in `gateway.yaml`, and trust the CA of your managed Postgres service.